**`OfBetaManagedAgentsAgents` or `OfBetaManagedAgentsAgent`**

`OfBetaManagedAgentsAgents` is the name of a beta union field in older v2 releases of the Claude Go SDK, and `OfBetaManagedAgentsAgent` is the same field in the latest release. It is one of six beta union field names that kept a stray `s` in earlier v2 versions; `OfBetaManagedAgentsAdvisors` is another. The spelling that compiles depends on the version you have installed. If Go calls one of these names `undefined` or an `unknown field`, try the other spelling.